**Zooming into one of several images**

When a conversation with Claude contains two charts, pixel coordinates alone do not say which chart to crop. The images are numbered in conversation order starting at 0, so the second chart is number 1. A zoom call aimed at it carries that number next to the four required edges:

```python
{"x1": 0, "y1": 0, "x2": 600, "y2": 300, "image_index": 1}
```

In the Claude Cookbook's Python `zoom` tool schema, the optional integer that holds this value is `image_index`, and a single-image conversation omits it.